**How to set up a new thesis with thesis-tracker**

These steps follow the thesis-tracker skill in the equity-research plugin of Anthropic's anthropics/financial-services repository, which tells Claude what to record when an investment thesis is first written down.

1. **Identify the position.** Give the company name and ticker, and say whether the position is Long or Short.
2. **State the thesis in 1-2 sentences.** The skill's own example is "Long ACME — margin expansion from pricing power + operating leverage as mix shifts to software".
3. **List 3-5 key pillars.** A pillar is a supporting argument for the thesis.
4. **List 3-5 key risks.** These are risks that would invalidate the thesis.
5. **Name the catalysts.** Catalysts are upcoming events that could prove or disprove the thesis, such as earnings, product launches and regulatory decisions. The skill tracks them in a catalyst calendar, a table headed Date, Event, Expected Impact and Notes.
6. **Set a target price or valuation,** meaning what the stock is worth if the thesis plays out.
7. **Set a stop-loss trigger,** meaning what would make you exit.

Check the result against the skill's standard of falsifiability: "if nothing could disprove it, it's not a thesis". The skill also asks that evidence against the thesis be tracked as rigorously as evidence in its favor.

Claude is told to store the thesis data in a structured format so that it can be referenced across sessions. If you manage multiple positions, the skill has Claude offer a full portfolio thesis review.